**Q: Rootless Podman, Claude Code with Bash sandboxing enabled, Linux. Builds die with `cannot clone: Operation not permitted`. What's the right setting?**

Use the `sandbox.excludedCommands` list, which holds patterns for commands that Claude Code can run outside its Bash sandbox. Rootless Podman creates user namespaces, and on Linux and WSL2 that kind of program can fail in a sandboxed command. For builds, a suitable entry is:

```
podman build *
```

Write the pattern so that it matches only the Podman commands you actually need. Anything that matches can run unsandboxed, with the same access to files and network hosts that you have, which is why a narrow pattern such as this one is better than a broad one.